Zero data retention (ZDR) and HIPAA have the same status for Agent Skills: not eligible. Skill data is instead retained according to Anthropic's standard policy. The status applies to two endpoints, `/v1/skills` and `/v1/messages` when the request uses `skills`. Agent Skills are the modular capabilities that bundle instructions, metadata and optional resources for Claude, and both Skill definitions and execution data fall under the standard retention policy.